Hardcoding a key is the wrong way to authenticate with the Claude API from TypeScript, and it is unnecessary. On a development machine, credentials can come from the `ANTHROPIC_API_KEY` variable, from `ANTHROPIC_AUTH_TOKEN`, or from an `ant auth login` profile. Passing a key explicitly, as in `new Anthropic({ apiKey: "your-api-key" })`, is reserved for situations that demand one particular key. For local work, the preferred choice is the constructor that finds credentials in the environment by itself, called with empty parentheses:

```typescript
import Anthropic from "@anthropic-ai/sdk";

const client = new Anthropic();
```